Choosing the tests for each PR, rather than running the same set every time, is the job of test impact analysis. Review feedback and failing CI checks can be handed to PR Steward (beta). The question of who must approve a change, and when Claude may approve it, goes to Claude Approvals (beta), which follows the rules and risk levels the team defines. Together these form the most mature level, Run, of the Deploy stage in the progression Anthropic suggests in "The path to an AI-native SDLC".